**What does "Active (legacy)" mean next to Claude Opus 5? Those two words seem to contradict each other.**

They describe two separate things. "Active" means that Claude Opus 5 is still available, so you can keep calling it. "Legacy" means that it is no longer the current Opus model; Claude Opus 5.6 holds that place, and you should consider migrating to it.

Two dates frame the lifecycle. Claude Opus 5 was released on July 24, 2026, and it will be retired no sooner than July 24, 2027, one year after release. Read the second date as the earliest possible retirement rather than as a scheduled shutdown day.